`anthropic-ai/sdk:<1.0` (PHP) and `gem "anthropic", "~> 1.0"` (Ruby) hold the Anthropic SDK at its last major version before API version `2026-10-21`. Claude models numbered 4.6 or lower don't support that version on Amazon Bedrock's `bedrock-runtime` endpoint and can return a 400 error for it. Each language also installs an AWS package.

PHP, with `aws/aws-sdk-php`:

```bash
composer require "anthropic-ai/sdk:<1.0" aws/aws-sdk-php
```

Ruby, with `aws-sdk-bedrockruntime`:

```bash
# Gemfile
gem "anthropic", "~> 1.0"
gem "aws-sdk-bedrockruntime"
```